A student named Noor sends her first hand-written requests to a Model Context Protocol (MCP) server and gets back the number `-32602`. She assumes the server has crashed and restarts it twice, with no change.

In MCP 2026-07-28 that code belongs to `InvalidParamsError`, a JSON-RPC error indicating that the method parameters are invalid or malformed. MCP returns it in various contexts when request parameters fail validation, including tools, prompts and pagination.

```ts
interface InvalidParamsError {
  message: string;
  data?: unknown;
  code: -32602;
}
```

Noor should look at the `params` she sent. The `message` gives a short description of the problem, and `data`, when present, carries additional information defined by the sender. An unexpected condition on the server's side would have produced a different code, `-32603` (`InternalError`).